A warehouse assistant points Claude Sonnet 5.5 at a link that always serves the latest photo of a loading dock. Each new camera upload overwrites the image at that address, so the link in the first message stays identical while the picture behind it changes.

That arrangement is risky on Claude models with preserved thinking. The Claude API's prefix check treats a change to an earlier message as something that can invalidate the thinking after it, and such a request can get a 400 error. For a file sent by URL, the API compares the bytes it fetched, so an unchanged address does not help when the content is different.

Whenever the content behind a URL can change, send the file as a `file_id` or as base64 data instead. Do this from the first request, so the conversation holds one fixed version of the photo throughout.